A professional research document carries no emojis, and that is the stated reason why S&P Global's earnings preview reports exclude them from headings, tables, chart labels and body text alike. The same reports are set in Arial Narrow throughout and aim for 4-5 printed pages, not counting the appendix. Each one covers a single company, takes the form of an HTML page and uses Chart.js for its charts. These rules come from the report template of the earnings-preview-beta skill, which sits in S&P Global's partner-built plugin inside the anthropics/financial-services repository.